**Telling apart the endings of a long Claude generation**

After requesting maximum output from the Claude Messages API, an application wants to know how much came back and what ended it. The amount is in `response.usage.output_tokens`. A response that got precisely the requested token count has the stop reason `max_tokens`. One that got all the tokens its input size left room for has `model_context_window_exceeded`. This Anthropic Python SDK example labels everything else a natural finish.

```python
count = response.usage.output_tokens
if response.stop_reason == "max_tokens":
    print(count, "tokens: requested amount reached")
elif response.stop_reason == "model_context_window_exceeded":
    print(count, "tokens: context window filled")
else:
    print(count, "tokens: natural completion")
```